# Troubleshooting: the authorization server does not accept an ID-JAG

**Symptom.** An MCP client using the Enterprise-Managed Authorization extension obtains an ID-JAG (Identity Assertion JWT Authorization Grant) from the enterprise identity provider, but exchanging it for an access token at the MCP server's authorization server does not work.

**Check 1: version and switch.** Several implementations add ID-JAG support at a specific release, and some keep it behind a flag or option.

- *Janssen Project*: support for issuing and accepting is Available since 2.2.0, but it is off by default. Enable the `identity_assertion_authz_grant` feature flag.
- *Keycloak*: the accepting role arrived in 26.7.0, is labeled Experimental, and sits behind the `identity-assertion-jwt` feature flag.
- *AuthPlane*: this self-hosted authorization server for MCP is Available for accepting. It uses the JWT bearer grant, enabled by default since v0.2.0, so confirm which version is installed.
- *Cloudflare `workers-oauth-provider`*: acceptance comes through the experimental `enterpriseManagedAuthorization` option, present since 0.7.0.
- *FastMCP*: version 4.0 or later is needed, and the support is in beta.

**Check 2: metadata.** An authorization server advertises support with these two entries:

```json
{
  "authorization_grant_profiles_supported": ["urn:ietf:params:oauth:grant-profile:id-jag"],
  "grant_types_supported": ["urn:ietf:params:oauth:grant-type:jwt-bearer"]
}
```

**Check 3: draft revision.** The IETF OAuth working group defines ID-JAG in `draft-ietf-oauth-identity-assertion-authz-grant`, and implementations follow different revisions of it. Janssen targets revision 04, whereas Keycloak's guide targets revision 01. When issuer and acceptor come from different vendors, look up the revision that each vendor documents.